A bioinformatician runs Claude Code on a remote server that she reaches over SSH. She needs to sign in to an MCP server and would rather do it from the shell than open an interactive menu.

Claude Code 2.1.186 added two CLI commands for this. They handle MCP server authentication without opening the interactive `/mcp` menu:

```bash
claude mcp login <name>
claude mcp logout <name>
```

Here `<name>` is the MCP server's name. For remote work, the release included `--no-browser` stdin redirect support, meant for completing the authentication over SSH. She runs `claude mcp login <name>` with `--no-browser` and finishes through stdin. When she no longer wants to be signed in, `claude mcp logout <name>` is the matching command.